# Code review: history handling in a Python agent with inline tools and MCP

This agent calls the Claude API with the beta `inline-tools-2026-09-15`, which defines tools through `tool_addition` blocks in appended `role: "system"` messages. It also connects MCP servers. `content` is the parsed JSON content list of a response, and the helper functions are the application's own.

```python
betas = ["inline-tools-2026-09-15",
         "mcp-client-2025-11-20", "mcp-client-2026-09-15"]

answer = content[0]
messages.append({"role": "assistant", "content":
    [b for b in content if b["type"] != "mcp_tool_listing"]})

if tool_withdrawn:
    delete_definition_message(messages)
    betas.remove(dated_tool_beta)
```

**The beta list has a redundant entry.** `mcp-client-2026-09-15` includes `mcp-client-2025-11-20` and is sent in its place. The newer header is available on the Claude API and Claude Models on Google Cloud (Anthropic managed).

**`content[0]` may not be the answer.** If the API fetched tool lists for this response, the content begins with an `mcp_tool_listing` block per fetched server. Skip those blocks when reading.

**Do not strip the listings from history.** Append `content` unchanged, and send `mcp-client-2026-09-15` on each request that contains a listing. Later requests then use the stored list rather than querying the server once more.

**Deleting the definition message is an edit.** Preserved thinking checks a replayed `thinking` block against the conversation before it, and removing or rewording a definition already sent changes that conversation like any other edit. Append a `tool_removal` by reference instead.

**The dated tool's header must stay.** A withdrawn or replaced tool leaves its definition in the history. Whatever beta header its dated `type` requires belongs on all remaining requests of the conversation.